**Briefing: StubHub on the Claude marketplace**

StubHub has a listing on the Claude marketplace, at claude.com/marketplace/plugins/stubhub. The page carries the tagline "Find tickets on the World's Largest Ticket Marketplace" and presents StubHub as a way to explore live events directly from Claude. A button labeled "Add to Claude" is how a user adds it.

*What a user gets.* The listing says that StubHub in Claude provides three kinds of ticket information in real time: live ticket availability, pricing, and view quality. It also says that this information comes with an assistant that remembers the user's preferences.

*How much is covered.* By the listing's account, StubHub has over 50 million listings across 200+ countries. The event categories it names are concerts, sports, theater, comedy and festivals, followed by "and more," so the five named categories are not presented as a complete set. The listing describes these events as discoverable "all in one place."

*Whose claims these are.* The description of StubHub as the world's largest ticket marketplace, the count of over 50 million listings and the figure of 200+ countries all come from StubHub's marketplace page, and they should be attributed to that page when repeated.